Sam has several MCP servers set up in Claude Desktop on Windows and now works in Claude Code under WSL. He would prefer not to retype each server's configuration, and he wants to know which entries will not carry over.

The import command fits:

```
claude mcp add-from-claude-desktop
```

Claude Code 2.1.333 (November 30, 2026) changed how this command behaves on WSL. It skips servers whose values look like Windows paths or use unset variables, and it names each server it skipped. It also says which config file it imports from. Sam reads the file name in the output to confirm the import came from the right place, then treats the named servers as his list of entries whose paths or variables need attention.